`AnthropicOkHttpClient`, `MessageCreateParams` and `Message` are the three Anthropic Java SDK classes behind a first Claude API request, one for each step. `AnthropicOkHttpClient.fromEnv()` produces the client from credentials in the environment. `MessageCreateParams` carries the model id, the token limit and the user's text. `Message` is the result of handing those parameters to `client.messages().create(params)`. The model id below is that of Claude Opus 5.6.

```java
AnthropicClient client = AnthropicOkHttpClient.fromEnv();

MessageCreateParams params = MessageCreateParams.builder()
    .model("claude-opus-5-6")
    .maxTokens(16000L)
    .addUserMessage("What is the capital of France?")
    .build();

Message response = client.messages().create(params);
```